**The instructions Claude Opus 5.5 has in claude.ai and the Claude apps**

On claude.ai, and likewise in the Claude apps, Claude Opus 5.5 works with a system prompt. People curious about that text don't have to infer it from the model's replies, since Anthropic has published it. The Claude Platform docs list it under the title "System prompt" among the reference links for Claude Opus 5.5, and what that link opens is exactly the prompt used on claude.ai and in the apps.